**Q: Record a skill in Cowork: who figures out which tools the skill needs?**

Claude does. Record a skill is the Claude Cowork feature in which you record your screen while walking Claude through a task, and Claude produces a skill that repeats your steps. While building the skill from that recording, Claude works out which tools and integrations the skill uses. Identifying them is part of the same process that turns the recording into a skill Claude can run again, a process that also spares you from writing a skill file or a prompt yourself.